The integration layer at a ferry operator is written in Elixir, and its developer plans to build each web request by hand to list the company's Claude add-ons. She needs to know what every call must carry.

The Plugins API, for Claude Enterprise organizations only, can be called directly over HTTP. Each request carries `x-api-key`, holding an Enterprise Admin API key, and `anthropic-version: 2026-10-21`:

```http
GET /v1/organizations/plugins
x-api-key: <Enterprise Admin API key>
anthropic-version: 2026-10-21
```

Any request that sends a JSON body carries one more header:

```http
content-type: application/json
```

Her HTTP helper can therefore attach the first two headers always and the third only when a JSON body is present. Colleagues who use the SDK or the `ant` CLI skip the version header, since both tools send `anthropic-version` on the caller's behalf.